**A sample progress-update instruction for Claude Fable 5.1**

The progress-update instruction below is a short system prompt line for Claude Fable 5.1. It tells the model when to write user-facing text and what each message should contain, which suits pair programming and other human-in-the-loop work where more updates are wanted.

```text
Before you start, say in a line what you're about to do; brief updates while you work help the user follow along. Close with a short recap that stands on its own — what you found, what you did, and what's next — so a reader who only sees the last message has the full picture.
```